**Q: Our existing tunnel-dedicated root uses ECDSA on P-256. Must we regenerate it on P-384 before using it with a Claude Enterprise MCP tunnel?**

The curve doesn't force a regeneration. For an MCP tunnel in Claude Enterprise, an ECDSA key on the certificate authority (CA) is acceptable on any of three named curves: P-256, P-384, or P-521. Other curves don't meet the requirement. The P-384 guidance concerns a CA that you're creating from scratch: in that case, use ECDSA P-384. Your existing root still has to satisfy the remaining CA requirements, such as being private, self-signed and signed with SHA-256 or stronger.